**Intermittent connection failures from a slow token endpoint**

When users of a Claude connector find that connecting works on some attempts and fails on others, token endpoint speed is worth checking. Responses that take several seconds produce exactly this kind of on-and-off failure. Claude allows 10 seconds for OAuth discovery, registration, and token responses and 30 seconds for refresh requests, and a remote MCP server's developer should keep endpoint latency well under those limits.